# How to move an SSH host to the OpenSSH client in Claude Desktop on Windows

Claude Desktop on Windows reaches the host of an SSH remote session through either an OpenSSH client or its own built-in SSH client. The `sshTransport` setting chooses between them. When `sshTransport` is unset or `auto`, a host that the device has reached only with the built-in client normally stays on that client.

To move such a host:

1. Confirm that the device has a usable OpenSSH client.
2. Set `sshTransport` to `system-openssh`.
3. Have the user connect once.

One successful connection with that setting is enough. From then on, earlier use doesn't hold any host on the built-in client, and this stays true even if you later remove the setting.

## What the user can't do

Editing the host's saved connection doesn't move it. Removing the connection and adding it again at the same address doesn't move it either.

## The jump host case

A host that is given a jump host, an intermediate server that the connection passes through, also moves to the OpenSSH client. The move happens at the host's first connection after the user quits and reopens Claude Desktop. Before that restart, the built-in client keeps connecting to the host and doesn't go through the jump host, so ask the user to restart the app after the jump host is added.

## Check the result

Open `ssh.log` in the logs directory. The text `master ready for` marks a connection by the OpenSSH client, and `[SSH2Connection] Connected to` marks one by the built-in client. If both appear for one connection, the later one counts.